**Q: I'd love to just ask Claude Code things like "which of my agent sessions failed?" How much glue code do I have to write to connect it to my Claude API resources?**

None. Install and authenticate the `ant` CLI, and Claude Code can operate on your API resources directly. It runs `ant` commands, parses their structured output, and uses the results to finish what you asked for, without custom integration code. Requests you could make include:

- "List my recent agent sessions and summarize which ones errored."
- "Upload every PDF in `./reports` to the Files API and print the resulting IDs."
- "Pull the events for session `session_01...` and tell me where the agent got stuck."